**Within: an organization's processes inside Claude**

Within is a plugin that appears in the Claude marketplace under the tagline "Explore your org's processes." Its stated job is to carry an organization's processes and operational knowledge into an AI assistant such as Claude, and the marketplace page offers an "Add to Claude" button for it.

The link between the assistant and the organization's information is the Within MCP. It connects to the user's Within workspace, and through that connection the user can do two things. The first is to query the organization's processes. The second is to explore the process index knowledge graph, a graph whose links tie processes to the systems and the teams connected with them. A user can therefore look at a process together with the systems and teams that the graph associates with it.

The marketplace listing also explains why the plugin exists. By its account, the aim is to "ground answers in how your business actually runs — not generic guesses." That wording is the listing's own claim about the plugin's purpose. It sets up a contrast between two kinds of answer: one that guesses in general terms, and one that rests on the organization's own processes and operational knowledge as reached through the Within workspace.